A canceled Claude Team plan subscription doesn't end the team's access on the day of cancellation. The team keeps using Claude until the end of the current billing cycle, and the organization isn't charged for the cycle after it. For example, if an Owner cancels partway through a billing cycle, the members still have Claude for the remainder of that cycle.